**Fast mode model list for the Claude API and compatible gateways**

Fast mode, requested by setting an agent's `speed` to `"fast"`, has per-model defaults on self-hosted Claude Managed Agents servers that use `anthropic` or a model gateway in the `anthropic-messages` format:

| Model | Default result |
| --- | --- |
| Claude Fable 5.2 | Accepted |
| Claude Opus 5.5 | Accepted |
| Claude Opus 5 | Accepted |
| Claude Opus 4.6 | Accepted, but runs at standard speed |
| Claude Opus 4.8 | Refused |

The refusal for Claude Opus 4.8 matches what the Claude API does.